`platform = "google_cloud"` sets up the Anthropic Terraform provider for Claude Models on Google Cloud (Anthropic managed). The block has three required arguments: `platform` itself, `google_cloud_project` for the project ID, and `workspace_id` for the workspace. This HCL shows a complete block with sample values for the project and workspace:

```hcl
provider "anthropic" {
  platform             = "google_cloud"
  google_cloud_project = "my-project-id"
  workspace_id         = "wrkspc_01AbCdEf23GhIj"
}
```